Autoscaling doubled the number of pollers behind a public library system's activity timeline, and each one politely stays under 100 requests per minute. Together they now trigger 429s from Anthropic's Compliance API.

A per-worker cap misses how the limit is counted. The shared limit is 600 requests per minute for each parent organization, or for the organization itself if it is a standalone Claude Console organization. Scheduled polling of the Activity Feed has to be budgeted on the aggregate rate across all keys, linked organizations and concurrent workers, and that total must stay below the limit. Seven workers at 90 requests per minute send 630.

Each worker can also watch the `anthropic-ratelimit-requests-remaining` response header, the budget left in the current window, and slow down as it falls, before any request is refused.